**Q: How can my Claude Code mod tell whether the transcript row it asked for actually showed up?**

Read the value that `$.ui.place` resolves with. This call (Claude Code v2.1.314 or later) adds a row, a line in the terminal transcript, but it doesn't always show one. When the terminal draws the row, the result is `{ isPlaced: true, requestId }`. In any other case `isPlaced` is `false` and `reason` says why, as in `no attached surface draws placed rows yet`.

```javascript
const placed = await $.ui.place({ id: 'build-status' })
if (!placed.isPlaced) {
  // placed.reason says why no row was drawn
}
```

A missing surface isn't the only cause. Another possible reason is the limit on how many rows a mod can have at one time.